**Q: We have chat retention configured and are about to roll out a Claude Desktop update past 6.28899.2. Anything to do first?**

Decide now whether any users' sessions must be kept. If `chatSessionRetentionDays` or `taskSessionRetentionDays` is set, Claude Desktop on third-party (3P) 6.28899.2 and later delete idle chats and tasks that earlier versions kept past the period you set. The app can delete many of them at once, shortly after it first starts on 6.28899.2 or later. Users see no notice, and deleted sessions can't be recovered.

If you want those sessions deleted, do nothing. To keep some users' sessions, make the configuration change that keeps them before those users' devices update. Don't rely on `sessionRetentionHold`: Claude Desktop stopped reading that key on December 17, 2026.